**`add_results` and its partner `add_response` (Claude async tools, Python)**

`add_results` stores tool results in Anthropic's Python example of an async tool loop on the Claude Messages API. If the `last_results` dict has entries, it pops the last message. It then overwrites entries by `tool_use_id` and appends one `user` message with all the values. `add_response` appends an `assistant` message and clears the dict, but only for non-empty content.

```python
last_results: dict[str, ToolResultBlockParam] = {}


def add_response(content: list[ContentBlock]) -> None:
    if content:
        messages.append({"role": "assistant", "content": content})
        last_results.clear()


def add_results(results: list[ToolResultBlockParam]) -> None:
    if last_results:
        messages.pop()
    for result in results:
        last_results[result["tool_use_id"]] = result
    messages.append({"role": "user", "content": list(last_results.values())})
```